The synthesize-research skill in Anthropic's product-management plugin separates opportunity areas from recommendations. Opportunity areas are drawn from the findings and cover user needs that are unmet or underserved, places where current solutions fall short, and new capabilities that would unlock value; they are prioritized by potential impact. Recommendations state what to build, change or investigate further, are tied back to specific findings, and are prioritized by impact and feasibility.